The Sentry autofix quickstart, found at `managed-agents/sentry-autofix` in the GitHub repository anthropics/claude-quickstarts, is a long-running Node server built on the Hono framework. Sentry sends it a signed `issue` / `created` webhook at `/webhooks/sentry`. The file `src/app.ts` runs an HMAC check on the delivery, accepts only `issue.created`, and passes the issue to `src/fixer.ts`, which starts one Claude Managed Agents session for that issue. A command-line entry point follows the same path with no webhook involved, taking the issue's Sentry short ID:

```bash
npm run fix -- SHOP-1A
```